**Claude Tag says it can't reach a host from a channel**

When Claude reports an unreachable host from a Slack channel in an Anthropic-hosted Claude Tag environment, the remedy depends on how the request travels. If it goes through Agent Proxy, as when a sandbox command such as `curl` sends it there, an admin can allow the host with a domain entry. That entry does nothing for the built-in fetch tool, which follows the environment's network access setting. The general fix is to give the channel an environment that allows the host.